**Q: I've got a whole folder of trip photos and I figured I could tell Claude to push the folder to my connected storage app in one go. Will that work?**

Not as a folder. File transfers with connectors, the beta feature that lets Claude send files to a connected app, handle files but not folders, so you'd send the photos as files. If several files are too large together, ask Claude to send them one at a time.

Be aware that a photo you attach may be sent as a smaller copy, so what arrives in the app may not be the full-size original.